NTM P/E, the price-to-earnings ratio on next-twelve-months earnings, is defined in the S&P Global plugin's `earnings-preview-single` skill as the latest price divided by NTM EPS. Claude obtains NTM EPS by adding the `consensus_mean_eps` values for the next 4 quarters of each ticker, taken from `consensus-eps.csv`. A peer with fewer than 4 forward quarters available has its NTM P/E marked "n/a". The report's appendix must note which 4 quarters were summed.